When tickets for a popular concert go on sale, the venue's fan-question assistant starts failing with `429 Too Many Requests`. Its current code reacts by resending each failed call immediately, in a tight loop, to Claude in Microsoft Foundry.

That status code means the application has exceeded its rate limit. Two remedies apply. First, implement exponential backoff and retry logic in the application, so that each retry waits longer than the one before. Second, if sale days regularly need more capacity, consider requesting a rate limit increase through the Azure portal or Azure support. The retry code cannot read its wait times from Anthropic's standard rate limit headers such as `anthropic-ratelimit-tokens-reset`, because Foundry does not include them in responses. Rate limiting on Foundry is managed through Azure's monitoring tools.